**New to this. How do I create an organization in Claude for Government, and what info should I have ready?**

A tenant administrator creates one from the Organizations page by expanding the **Add organization** section. The form asks for three things:

- **Name**: what the organization will be called. Renaming it later means contacting Anthropic.
- **Primary Owner email (optional)**: creates an account for the organization's first Primary Owner, and can be left blank.
- **Billing account**: the pool that supplies the organization's credits and seats.

Once added, the organization shows up in the list right away, and you can click through to its organization admin view. It still needs a routing rule and seats before people can use it.